**Hard incompatibilities versus limits**

*Terse question: which Messages API features rule out async tools, and which merely restrict them?*

Async tools let you answer a slow custom tool call with `status: "running"` and send the outcome later, on Claude Opus 4.8 and newer models. Two features can't be combined with them at all:

- batch processing
- compaction on demand

Five others have limits when used together with async tools:

- the `thread` field
- server tools
- the MCP connector
- programmatic tool calling
- server-side fallback

One rule touches three of those five: calls to server tools, calls to MCP connector tools, and calls made by Claude's code in programmatic tool calling can't themselves be async. Check the limits for each feature that your agent uses before you build.